**Python example of a Claude Managed Agents session capped at $1.25? Also, can I confirm the cap afterward?**

Add `budget` to the create call in the Python SDK. Claude Managed Agents is in beta, and the method lives under `client.beta.sessions`. This assumes that `agent` and `environment` are resources you already created:

```python
session = client.beta.sessions.create(
    agent=agent.id,
    environment_id=environment.id,
    budget={
        "type": "limit",
        "max_list_cost": {"amount": "125", "currency": "USD"},
    },
)
print(session.id, session.budget.max_list_cost.amount)  # sesn_01... 125
```

The response carries the cap, so `session.budget.max_list_cost.amount` gives it back to you. It prints `125` because the amount is in US cents, and 125 cents is $1.25. The cap applies to list cost, which is the session's consumption priced at public list rates.